**We're wrapping Zoom Virtual Agent in our Android and iOS apps. I've heard that adds a step a plain web embed doesn't have. True?**

Yes. The virtual-agent skill of the Zoom plugin for Claude gives mobile wrappers their own step, the sixth of seven in the Zoom Virtual Agent lifecycle: forwarding bridge events. The ones it names are `support_handoff`, exit and URL commands. The skill's architecture also lists an optional native bridge for Android/iOS. In sequence, the forwarding step comes after the app reacts to `open`, `close`, `engagement_started` and `engagement_ended`, and before the final step, where the session is ended with `endChat` and handlers are detached.